`InvitePhoneUserInfo` is a Zoom Video SDK for Windows struct with three `const zchar_t*` fields: `countryCode`, `phoneNumber` and `displayName`. `ZoomVideoSDKViewSize` is a smaller struct from the same SDK, made up of an `int` named `width` and an `int` named `height`. The Zoom plugin's Windows API reference in anthropics/knowledge-work-plugins lists both under its "Misc" structures, with these definitions.

```cpp
struct InvitePhoneUserInfo {
    const zchar_t* countryCode;
    const zchar_t* phoneNumber;
    const zchar_t* displayName;
};

struct ZoomVideoSDKViewSize {
    int width;
    int height;
};
```